**Anthropic Python SDK 0.124.0**

Version 0.124.0 of the Anthropic Python SDK, released on 2026-08-19, marked two APIs as generally available (GA): the Files API and the Skills API. The same release added two toolsets, one for computer use and one for browser use. It came out one day before 1.0.0, the SDK's breaking release of 2026-08-20.